**Using Datadog from inside Claude Code**

Someone who wants to work with Datadog directly in Claude Code can do so through a preconfigured Datadog MCP server. That server is what links the two products, and it is supplied by a plugin that is still in preview. The plugin is named simply Datadog, and its listing appears in the Claude plugin marketplace at claude.com/marketplace/plugins/datadog.